**Glossary for Claude's token counting endpoint**

**Token counting.** The Claude API method `messages/count_tokens`, which reports the total input tokens of a message before it is sent. Its input has the structure used to create a message, with system prompts, tools, images and PDFs all supported.

**`invalid_request_error`.** The error that token counting returns for three kinds of input, each of which the Messages API itself accepts: server tools (with one exception), the MCP connector, and `image` or `document` blocks that have a `url` or `file` source.

**Server tools.** The group of tools that includes web search, web fetch, code execution and tool search. A counting request that contains any of these four fails.

**Advisor tool.** The single server tool that token counting permits. Its count is limited in scope: it covers the executor's first sampling call and nothing beyond that.

**MCP connector.** The feature through which a Messages API request uses MCP servers. Such a request cannot be measured ahead of time with token counting.

**`usage` object.** The part of a Messages API response that reports the tokens used. It is where a developer finds the consumption of requests that rely on web search, web fetch, code execution, tool search or MCP servers.

**`document` block.** The content block that carries a PDF. For counting, the PDF has to be embedded as base64; pointing to it through a `url` or `file` source produces `invalid_request_error`.

**Base64 source.** The encoding in which images and PDFs are sent in order to be counted.